**Q: Since there's no MCP client in the middle and everything goes through the Messages API, I take it MCP connector calls count as zero data retention?**

That assumption is wrong. The MCP connector is the beta Claude Platform feature that lets a Messages API request reach remote Model Context Protocol (MCP) servers without a separate client, and it is not eligible for zero data retention (ZDR). Data is retained according to standard policy.

Going through the Messages API directly doesn't change the feature's eligibility. When a request uses the connector, meaning it defines servers in `mcp_servers` and references them with an `mcp_toolset` entry in `tools`, expect the standard retention policy to apply to it.